Annual planning starts next month, and a fund's head of value creation has budget to back only a few technology projects. He wonders whether one of the firm's installed Claude skills fits, and what he should type to start it.

In the private-equity plugin of Anthropic's anthropics/financial-services repository, the `ai-readiness` skill is meant for three occasions: quarterly portfolio reviews, annual planning, and deciding which companies get AI investment first. His case matches two of them. The skill triggers on phrases such as "AI readiness", "AI opportunity scan", "where should we deploy AI", "AI across the portfolio", "AI quick wins" and "which portcos are ready for AI". "Portco" is shorthand for a portfolio company. Asking Claude "where should we deploy AI" next year uses one of those phrases directly.